**I've written my own session storage backend for the Claude Agent SDK. How do I know it behaves the way the SDK expects?**

Run it through the conformance suite that ships with both the TypeScript and Python Claude Agent SDKs. Your backend is a `SessionStore` adapter, the object that mirrors session transcripts to an object store, key-value store, or database. The suite asserts the behavioral contract that the two required methods, `append` and `load`, must satisfy, along with the contract for the optional methods that list sessions, list session summaries, delete sessions, and list subkeys.

You don't need a complete adapter to use it. Tests for an optional method skip automatically when your adapter doesn't implement that method, so a minimal store with only `append` and `load` can be validated as it stands.